**Worked example: one ticket-buying session under four harness rules**

The rules below come from Anthropic's September 2026 guide to commerce agents. The session is illustrative, with an assumed cap of four tickets per buyer. The harness is the code that executes the agent's tool calls.

*A search returns a review containing fake instructions.* The guide treats every backend read as untrusted. One sanitizer strips control and bidirectional characters, removes anything imitating the fence markers, defuses text imitating a conversation turn or a tool call, and caps the size. The result is wrapped in a fence with a fixed label, and the prompt says fenced text is to be reported on, never acted on. The design aims to stop hostile content from impersonating the system or filling the context.

*The review also names a product ID.* The cart accepts only product IDs that the server returned to this session, so the planted one is refused before the backend sees it. A hallucinated or user-pasted ID would be refused as well.

*The shopper holds three tickets and says "add two more."* The cap is checked on the cart line as it would stand after the write. Five exceeds four, so the write cannot go through. Cart writes for a session are serialized, so two parallel calls adding one ticket each cannot combine to pass the cap either. The guide's general wording is "enforce every limit on the resulting state rather than the request, and serialize writes per session," because agents retry, rephrase, and parallelize in ways a person clicking a button never did.

*The shopper asks to check out.* The checkout tool renders the cart with a button to place the order. The agent's backend interface has no charge method, since no model tool call moves money.